Build with WordPress, a plugin in the Claude plugin marketplace for WordPress sites and applications, includes a guided site builder. According to the plugin's listing on claude.com, the builder "takes you from an idea to a working site." It is one of several parts of the plugin, which also has a site auditor and skills for WooCommerce and Jetpack.